A developer at an e-learning company is assembling an agent that researches programming trends and posts findings for the curriculum writers. She has written down the Notion server's address in the agent definition and now has to fill in the list of what the agent can use.

The Field monitor quickstart for Claude Managed Agents shows the pattern. Its `tools` list has two entries: the agent toolset, `agent_toolset_20260401`, and an `mcp_toolset`, which brings in the tools of a declared MCP server.

```yaml
mcp_servers:
  - name: notion
    type: url
    url: https://mcp.notion.com/mcp
tools:
  - type: agent_toolset_20260401
  - type: mcp_toolset
    mcp_server_name: notion
```

The value of `mcp_server_name` is `notion`, the same string as the `name` of the server under `mcp_servers`. In her own frontmatter she writes both entries and keeps those two strings identical.